**Q: I built a Claude artifact that pulls from my connected apps. When coworkers open it, they see my data, correct?**

Normally they don't. A shared artifact that pulls from connected apps uses the viewer's connections, not yours. If a coworker can't access one of the data sources, that part of the artifact shows an error instead of your data. One case works differently: a Claude Data dashboard shared with live sharing shows people in your organization results from your connection. For every other artifact, expect each viewer to see only what their own access allows, and expect an error in any part that depends on a source they can't reach.